You are allowed to mount a file in a Claude Managed Agents session (beta) without saying where it should go, in which case it lands at `/mnt/session/uploads/<file_id>`. The agent still has to work out what the file is, so upload it under a name that describes its contents, such as `march_inventory.csv`. The setting that you may skip is `mount_path`, which appears as `mountPath` in the Java and PHP SDKs and as `MountPath` in the C# and Go SDKs.